**What `MessageParam` and `BetaMessageParam` still allow in Python SDK v2**

In version 2 of the Anthropic Python SDK, `anthropic.types.MessageParam` and `anthropic.types.beta.BetaMessageParam` are unions rather than single `TypedDict` types. They remain usable in annotations such as `list[MessageParam]`. Calling or subclassing either name raises a `TypeError`. A call becomes an annotated dict:

```python
# Before
message = MessageParam(role="user", content="Hello")

# After
message: MessageParam = {"role": "user", "content": "Hello"}
```

For a subclass, inherit from a role type such as `UserMessageParam`. Messages already written as dict literals are unaffected.